Changing one setting of a Zoom Phone site means choosing an HTTP method against a single path. Adding a site setting uses `POST`, with operation ID `addSiteSetting`. Updating it uses `PATCH` (`updateSiteSetting`), reading it uses `GET` (`getSiteSettingForType`), and deleting it uses `DELETE` (`deleteSiteSetting`). All four calls share the path `/phone/sites/{siteId}/settings/{settingType}`, which the Zoom plugin in anthropics/knowledge-work-plugins records under the Sites tag of its Zoom Phone API reference.